The termination-review skill in Anthropic's employment-legal plugin ties four of its default high-risk flags to specific legal risks. A recent complaint to HR, an ethics hotline or a regulator signals a retaliation claim. Being on or recently back from protected leave (FMLA, the Family and Medical Leave Act, or state equivalents, disability, parental, military) signals leave-law interference or retaliation. A protected class recently disclosed or made visible, as with a pregnancy announcement, religious accommodation request or disability disclosure, signals a discrimination claim. Raising concerns about illegality, safety or fraud implicates federal and state whistleblower statutes.